The Claude Platform on AWS SDK client, such as `AnthropicAWS` in Python, throws at construction time when the AWS region or the `workspace_id` is missing. No request is sent in that case. If `AWS_REGION` or `ANTHROPIC_AWS_WORKSPACE_ID` is unset and no argument replaces it, the error comes from the constructor call below:

```python
from anthropic import AnthropicAWS

client = AnthropicAWS()
```